A help-desk tool sorts incoming tickets into a dozen categories using Claude Opus 5.5. The job is simple, and the developer has been hunting for an off switch so the model skips its reasoning step, even adding "don't think, just answer" to the prompt.

No such switch exists on this model. Claude Opus 5.5 (`claude-opus-5-5`) uses adaptive thinking, in which the model decides how much to think, and on Opus 5.5 it is always on and can't be turned off.

The control the developer does have is the effort parameter, which steers thinking depth. On the Claude API its default for Opus 5.5 is `medium`, so requests that leave effort unset are running at that level. To change how deeply the model thinks about tickets, the developer adjusts effort rather than trying to disable thinking.